Workspaces and agents on Claude Platform are resources that can be described declaratively and managed as code. Anthropic's client SDKs are general-purpose Messages API clients and the `ant` CLI is meant for shell scripting and interactive use, so this job has a tool of its own. The official choice is Anthropic's Terraform provider, which goes by the name `anthropics/anthropic`.